**Q: What changes in my terminal setup if I pause an agent with my SSO login instead of the server key? (Self-hosted Claude Managed Agents.)**

The single sign-on token has to be an administrator's or the agent creator's. In a terminal that points at your server, unset `ANTHROPIC_API_KEY` and set `ANTHROPIC_AUTH_TOKEN` to the token. Then drop the `x-api-key` header and send a bearer header in its place:

```bash
unset ANTHROPIC_API_KEY
curl "$ANTHROPIC_BASE_URL/v1/agents/agent_local_011CYm1BLqPXpQRk5khsSXrs/pause" \
  -sS \
  --fail-with-body \
  -X POST \
  -H "Authorization: Bearer $ANTHROPIC_AUTH_TOKEN" \
  -H "anthropic-version: 2026-10-21" \
  -H "anthropic-beta: managed-agents-2026-04-01"
```

The same substitution applies to the later requests you send, not only to this one. The pause ends the sandboxes of the agent's sessions, idle ones too.